A finance director receives a request from sales for five new vendor subscriptions, several of which seem to do the same job. Before approving it, he looks for a company that faced a similar list and chose another route. OpusClip, an AI video clipping startup, is one, as Anthropic's case study tells it. By September 2025, Franz-Josef Schrepf, its Head of Enterprise Revenue and Partnerships, had spec'd out a go-to-market (GTM) software stack: revenue intelligence, sales engagement, data enrichment, signal providers, and CRM middleware. Combined, the tools would have cost six figures and taken months to roll out, with significant overlap between vendors. In October, Schrepf started experimenting with Claude Code. OpusClip's engineering team already used it, but no one had yet brought it to the GTM side of the business.